A tech lead has a Claude Code hook that checks each file after Claude edits it and rejects changes that break the team's style rules. She is tired of copying the complaint from the check into the chat and asking Claude to fix it.

Her hook is a `PostToolUse` hook, and Claude Code 2.1.139 (May 11, 2026) added a config option for exactly that event: `continueOnBlock`. Setting it to `true` feeds the hook's rejection reason back to Claude and continues the turn. In the configuration of her `PostToolUse` hook she adds:

```json
"continueOnBlock": true
```

Claude then receives the reason for the rejection directly and carries on in the same turn. The option was introduced for `PostToolUse` hooks, and she needs version 2.1.139 or later to use it.